The Claude Science desktop app for Windows has two SHA-1 certificate thumbprints that matter to admins who allow it by thumbprint. Both belong on the allow list until every PC runs version 0.1.61 or later:

* From version 0.1.61: `60C2D9C51F09822FFF4F194DE9EEDB67451292D1` (valid until October 28, 2027)
* Through version 0.1.60: `0D7581D2C51C59DF686C3000C70BF543F9F6C6CB`

Allowing the publisher, Anthropic, PBC, is the recommended alternative, since renewal produces a new thumbprint. Access to this standalone app ended on December 16, 2026 (January 8, 2027 for Enterprise).